**Organization `update` methods in the Anthropic Rust SDK use POST**

The `update` methods for organization API keys, external keys, federation issuers and federation rules share one HTTP convention in the Anthropic Rust SDK. Each of these beta methods, reached through `client.beta().organization()`, sends a `POST` to the path of the resource being changed. None of the four uses PUT or PATCH.

```text
api_keys().update(ApiKeyUpdateParams)
    POST /v1/organizations/api_keys/{api_key_id}
external_keys().update(ExternalKeyUpdateParams)
    POST /v1/organizations/external_keys/{external_key_id}
federation().issuers().update(IssuerUpdateParams)
    POST /v1/organizations/federation_issuers/{federation_issuer_id}
federation().rules().update(RuleUpdateParams)
    POST /v1/organizations/federation_rules/{federation_rule_id}
```